**Q: I came across Kick while browsing the Claude marketplace and assumed it was some kind of task manager or productivity app. Am I right?**

No, Kick is an accounting product. Its listing in the Claude marketplace on claude.com calls it "the accounting ledger that helps you scale your judgment." That phrase is the listing's own description of Kick. The rest of the page fits the bookkeeping focus: it mentions categorizing transactions, reconciling books, posting journal entries and running custom reports. The plugin does include a tool named `tasks_query`, but it sits in a list alongside `journals_query`, `accounting_query` and `opening_balances_query`.